**Finding out who asked for a directory connector in the Claude API**

To see which members have asked for one particular directory connector, send a GET request to the `requesters` path beneath that connector's ID in the Claude API's beta organization API. Each request shows up as one entry, and the entries run from newest to oldest.

```
GET /v1/organizations/connector_requests/{directory_connector_id}/requesters
```

The placeholder `{directory_connector_id}` is replaced with the ID of the directory connector in question. This operation is named List Connector Request Requesters.